A DJ's music-library tagger, built on `claude-opus-5-6`, sometimes reports that the track folder is empty. On other occasions it refers to a list of tempos computed a moment earlier, and the command fails. The app offers Claude a client-side Bash tool on the DJ's laptop along with the Claude API's code execution tool.

That pairing puts Claude in a multicomputer environment: code execution runs in Anthropic's sandboxed container, and the Bash tool runs on a machine that the developer controls. In this setup `claude-opus-5-6` can sometimes choose the wrong tool or act as though both places share state, which matches both symptoms.

The remedy is system prompt text that spells out the difference, for example:

```text
Variables, files, and state do NOT persist between execution environments.
Use bash for the user's local music files.
Use code_execution for general-purpose computation in Anthropic's sandbox.
Include outputs explicitly in later tool calls to pass results across.
```